A team lead has to give finance a rough figure for testing a Claude prompt against three models, and wants a real reference point.

Claude Academy's example eval offers one. The fictional consultancy Meridian has 50 cases, each a project report plus its expected answer. As of August 2026, one pass through those 50 cases cost:

| Model | Standard price | Batch API price |
|---|---|---|
| Claude Haiku 4.5 | $0.0468 | $0.0234 |
| Claude Sonnet 5 | $0.1301 | $0.0650 |
| Claude Opus 5 | $0.3432 | $0.1716 |

The Batch API column is lower because that API runs requests for half the usual price for input and output tokens, with answers collected later, usually within the hour. These figures describe Meridian's cases on that date, so the lead should check today's prices before quoting a number for a different set of cases.